**Sonnet 4.5 retirement on cloud platforms**

Sonnet 4.5 has retired on Google Cloud's Agent Platform, Microsoft Foundry, Claude Platform on AWS and Claude Models on Google Cloud (Anthropic managed). Requests to it on those platforms fail, and that includes Claude Code's background tasks. Whichever Claude Code version you run, replace Sonnet 4.5 everywhere your configuration names it. Places to check include the `ANTHROPIC_DEFAULT_SONNET_MODEL` and `ANTHROPIC_MODEL` environment variables, the `--model` flag and the `availableModels` allowlist.